"Official Anthropic marketing email addresses" is an article in the Claude Help Center's "Privacy and legal" collection, and its subject is the addresses that are official for Anthropic's marketing email. The same collection at support.claude.com contains a separate article, "Unauthorized Anthropic stock sales and investment scams", which covers the unauthorized sales and scams named in its title.